**SEP-2468 (Model Context Protocol)**

SEP-2468, titled "Recommend Issuer (iss) Parameter in MCP Auth Responses", is a Standards Track proposal for the Model Context Protocol (MCP). It was created on 2026-03-25 and has reached Final status. The document is now kept as a historical record of the design as it was accepted, so it does not reflect changes made to the protocol after finalization. For authoritative requirements on how MCP authorization responses use the issuer parameter, implementers should consult the current MCP specification and its changelog.